Several unfamiliar IAM roles show up in a weekly asset report at a language-learning company, each with the same 20 characters of hex in the middle of its name. The report's owner needs a label for each one.

They come from the Enterprise Frontier Safeguards (EFS) CloudFormation stack for the company's customer-held Amazon S3 bucket on Claude Platform, and they are roles that Anthropic assumes. The hex string is the RoleDigest, a value tied to one organization id, user profile ID and bucket name. Five of the stack's seven roles are:

- `anthropic-efs-${RoleDigest}-ingest`, for writing
- `anthropic-efs-${RoleDigest}-read`, for reading
- `anthropic-efs-${RoleDigest}-maintenance`, for maintenance
- `anthropic-efs-${RoleDigest}-media-erasure`, for erasing media
- `anthropic-efs-${RoleDigest}-verify`, for "Test setup" and later checks

Every stack has all seven roles whether used or not, so an idle role is normal. The roles should not be edited after deployment, and with a wrong RoleDigest Anthropic cannot find them.